A session cost that drops back to $0 in Claude Code's `/usage` is the normal result of starting a new session with `/clear`, which resets the totals in the Session block. If the totals keep growing after a clear, the version explains it: releases earlier than v2.1.211 carried them over `/clear` and added to them for as long as the Claude Code process lived.